**Q: Zoom Linux bot, `Join()` returns an error. Retry or quit?**

It depends on the code. The Linux Meeting SDK bot example in the partner-built Zoom plugin (`anthropics/knowledge-work-plugins`) decides with a helper named `shouldRetryJoin`. Configuration errors are not retried: `SDKERR_WRONG_USAGE`, `SDKERR_INVALID_PARAMETER` and `SDKERR_MODULE_LOAD_FAILED`. Network or server problems, `SDKERR_NETWORK_ERROR` and `SDKERR_SERVICE_FAILED`, are retried. Any error the function doesn't recognize falls to the default case, which also retries, to be safe.

```cpp
bool shouldRetryJoin(SDKError err) {
    switch (err) {
        case SDKERR_WRONG_USAGE:
        case SDKERR_INVALID_PARAMETER:
        case SDKERR_MODULE_LOAD_FAILED:
            return false;  // Configuration errors, don't retry
        case SDKERR_NETWORK_ERROR:
        case SDKERR_SERVICE_FAILED:
            return true;   // Network/server issues, retry
        default:
            return true;   // Unknown error, retry to be safe
    }
}
```